Keeping Claude from executing Bash commands that can cause data loss takes three settings in a rule file for Anthropic's hookify plugin:

```markdown
event: bash
pattern: rm\s+-rf|dd\s+if=|mkfs|format
action: block
```

The pattern joins four alternatives with `|`, covering rm -rf, dd if=, mkfs and format. Since the action is `block` instead of `warn`, a matching command is prevented from running. The hookify README presents these settings as an example rule named `block-destructive-ops`.